A fleet-maintenance dashboard's unlink job compares the error field with known strings. Sometimes the field holds a nested structure, or the body isn't JSON, and the job halts.

Some refusals from the Claude Platform OAuth (beta) revocation endpoint, `https://auth.claude.com/v1/oauth/revoke`, carry only a status. Their body might not be JSON, and when it is, `error` is an object instead of a string. The job should act on the status:

| Status | Meaning | Action |
| --- | --- | --- |
| `400` | A parameter exceeds its length limit | Fix the request; don't retry |
| `429` | Your IP address sent too many failed requests | Retry with backoff |
| `500` | `auth.claude.com` failed to process it | Retry with backoff; contact support or your account team if it persists |
| `501` | Anthropic turned the endpoint off | Don't retry; contact support or your account team |

A `503`, meaning an unfinished request, is also retried with backoff.